A nonprofit's office manager, an Owner on a Claude Team plan, has just saved new company-wide rules asking for formal English and short answers. She wants to know they work before she tells the staff. These rules are organization instructions, available on Team and Enterprise plans and applied in chat, Claude Cowork, and Claude Code. To test them after saving, she starts a new Claude conversation and tries a few different types of questions, for example a donor letter draft, a factual question, and a request for an event checklist. Varied prompts confirm that the instructions hold across a range of topics. Changes may take up to an hour to take effect across Claude products, so an early miss calls for another try later. Claude for Word is no place to test, since the instructions don't apply there.